**My function ran and I have its output. What exactly goes in the message I send back to Claude through the OpenAI SDK?**

With `tools`-style calls, send a `tool` role message containing `tool_call_id` and `content`. Claude's OpenAI SDK compatibility layer takes that `content` as a string or as an array of `text` parts, and it ignores `name`. In Python, where `call_id` holds the ID of the tool call you are answering:

```python
{"role": "tool", "tool_call_id": call_id, "content": "18 degrees and cloudy"}
```

The `function` role follows different rules. Its `content` is a string, and `name` is required even though the layer ignores the value:

```python
{"role": "function", "name": "get_weather", "content": "18 degrees and cloudy"}
```